Two values, an AWS region and a Claude workspace ID, have to reach a PHP client before it can use Claude Platform on AWS. One route is the environment, through `AWS_REGION` and `ANTHROPIC_AWS_WORKSPACE_ID`, followed by `new Anthropic\Aws\Client()`. The other is named constructor arguments, shown below. Either way, the two required packages come from `composer require anthropic-ai/sdk aws/aws-sdk-php`.

```php
new Anthropic\Aws\Client(awsRegion: '...', workspaceId: '...')
```